A Bundle credential's rule events in Claude Tag use exactly the fields that a domain entry's rule events use. In the Activity Feed, `ccr_agent_proxy_rule_created` follows the addition of a credential, and `ccr_agent_proxy_rule_updated` follows a change to its hosts or paths. Those events carry `hosts`, `ports`, `methods`, `hosts_truncated`, `ports_truncated`, `path_pattern_count` and `action`. They contain no secret and no path prefix text. Use of the Claude Tag API, which is in beta, is restricted to Claude Enterprise organizations.